A comment from someone who isn't the pull request's author, lacks write access to the repository, and isn't a bot can still be seen by the agent working on that pull request. Such a comment is outside what Anthropic's service sends to the session, which is the comments and reviews of the author, people with write access, and bots. A direct read of the pull request, however, exposes it. This holds for PR Steward sessions in an Anthropic-hosted environment.